Anthropic's submission portal for the Claude directory takes plugin submissions in two forms. In the first, the developer points the portal at a remote MCP server. In the second, the developer submits a GitHub repo that bundles MCP servers and skills. Both routes are part of the same portal, which is available to developers on paid Claude plans.